To find out when Claude wants a wind check, a drone-survey company scans the reply text for phrases like "let me look that up." The pattern misses half the cases.

The Claude Messages API signals this in structured fields. When Claude wants a client tool run (a function that your application provides), the response has a `stop_reason` of `tool_use` and carries one or more content blocks of type `tool_use`:

```json
{
  "type": "tool_use",
  "id": "toolu_01A09q90qw90lq917835lq9",
  "name": "get_weather",
  "input": { "location": "San Francisco, CA" }
}
```

Three fields matter here. `id` is a unique identifier for this one block. `name` tells you which tool is being used. `input` is an object holding the arguments passed to that tool. The survey app can drop its phrase matching, test `stop_reason`, and loop over every `tool_use` block, since there may be more than one.